**Scheduling `renew-cert`**

The `renew-cert` command renews the server certificate of a Claude Enterprise MCP tunnel running on Docker Compose, and you have to schedule it yourself. Run it daily, for example with cron, as a user with access to Docker, and set up an alert for failures:

```bash
cd /path/to/mcp-tunnel && docker compose run --rm -T setup renew-cert --output=dir:/data --renew-before=720h
```

The only deployments that skip this schedule are those using the option called your own server certificate.